A vice dean at a regional university has heard faculty members ask, meeting after meeting, whether the school could work formally with the company that makes Claude. She doesn't want to sign anything yet. What she wants first is to understand how such relationships with universities work and whom to ask.

Anthropic has an Education team for this kind of question. Academic institutions can reach it through the education-plan contact page on claude.com, at https://claude.com/contact-sales/education-plan. The page is headed "Contact Anthropic's Education team" and invites visitors to "Connect with us to learn more about how Anthropic partners with academic institutions." Because its stated purpose is learning about partnerships, it matches what the vice dean needs at this stage. She opens that address and uses it to get in touch with the Education team.